**A letter to a new teammate about our Ruby agent**

Welcome aboard. You will spend your first week in the loop below, so here is the background. We call Claude Opus 5.6 through the Ruby SDK's tool runner, a beta helper that executes tools when Claude asks for them and keeps the conversation state. We also tag each tool result with `cache_control` so that prompt caching applies to it.

```ruby
runner = client.beta.messages.tool_runner(
  model: Anthropic::Model::CLAUDE_OPUS_5_6,
  max_tokens: 1024,
  tools: [SearchDocuments.new],
  messages: [{role: "user", content: "Search for information about the climate of San Francisco"}]
)

loop do
  message = runner.next_message
  break unless message

  tool_results_message = runner.params[:messages].last

  if tool_results_message && tool_results_message[:role] == :user && tool_results_message[:content].is_a?(Array)
    tool_results_message[:content].each do |block|
      if block[:type] == :tool_result
        block[:cache_control] = {type: "ephemeral"}
      end
    end
  end

  puts message.content
  break if message.stop_reason != :tool_use
end
```

You may go looking for a method that hands you the results. Ruby's runner has no such hook. By the time `next_message` returns, it has already added them as the final entry of `runner.params[:messages]`, and we edit them in place. Please keep that edit ahead of the next request, because that request is what delivers them to Claude. The checks for presence, a `:user` role and array content confirm that the last entry can hold tool results before we touch it.

You mentioned a PHP background. Expect the reverse habit here. With the PHP runner, you build the results yourself and call `pushMessages()`, which replaces the automatic append for that turn. In Ruby we allow the append and change what it produced.

If you are ever lent to the Rust team, none of this carries over. The Rust SDK has no tool runner, so they write the manual tool-use loop and shape results there.